Commands in Anthropic's Small Business plugin, such as `/close-month` or `/call-list`, chain skills together and inherit the connector requirements of those skills. The plugin's connector map states the rule this way: "The lead skill's requirement decides whether the command can start; optional legs degrade per skill." A command's starting gate therefore comes from its lead skill, and each optional leg degrades according to the skill that runs it.